**Q: Experienced with agents, new to Claude's multi-model setups. When does delegating to cheaper subagents actually pay?**

The clearest measured case is work too large for one context window. In the orchestrator strategy, one model splits the job and hands parts to subagents. With subagents on the next model down, up to 25 at a time, Anthropic measured about a third less cost than the orchestrator's model alone at its default effort, with no measurable quality loss on that work. The pairing was Claude Opus 5.5 with Claude Sonnet 5.5 subagents on a defect-search benchmark.

For routine work, measure first, checking accuracy along with cost. To build one, use multiagent orchestration in Claude Managed Agents, where the orchestrator and each subagent get their own model.